**Q: My wifi on the train is flaky. What happens in Claude Code if the connection cuts out in the middle of a request?**

That depends on how far Claude got. If the connection drops before Claude has completed any part of its response, including its thinking, Claude Code re-issues the request with exponential backoff and the turn continues. This holds even if some text had already started streaming.

The handling changes when the drop comes after Claude finished thinking but before it started any text or tool call. Claude Code then re-issues the request up to two times in quick succession. If the connection keeps dropping at that point, the turn ends with:

```
Connection lost before a response was produced
```

Before v2.1.227, that message read `Connection closed while thinking, before producing a response`.